Which identifiers may your code attach to a Claude request, and from where may it send them? For traffic through Claude Models on Google Cloud (Google managed) or Amazon Bedrock, the answer has two parts. Attach only values that identify profiles you made for your end customers. Send them only from Google Cloud projects or AWS accounts already linked to the organization where those profiles are created. These values are user profile IDs, carried in the `anthropic-user-profile-id` header on the Google managed platform and in the request body on Bedrock.